**Keeping a bad mark out of the drift table**

A faulty valuation that enters a drift table unannounced can distort drift % and performance %. To prevent that, Claude is told to report every tripped check openly and name the conclusions depending on the doubtful figure. The checks number seven. One of them, Reconciliation, sets the holdings total against the reported portfolio value; the other six are Temporal, Magnitude, Aggregation, Completeness, Staleness and Duplication. Together they form the data-sanity gate that precedes drift analysis in portfolio-rebalance-review, a skill in Anthropic's Claude for Financial Advisors plugin.